**We negotiated a discount. What number should I type as our spend limit?**

*I want Claude Models on Google Cloud (Anthropic managed) to cut off near our real budget, and I figured the limit tracks what we actually pay.*

It tracks list prices, before discounts. Convert your budget into list-price terms first, or the limit will trigger while your discounted cost is still under budget. Once counted spend reaches a limit that you set, requests come back with the spend limit error, so your application should handle that response.

Leave some margin as well. Counting recent usage can take a few hours, and during that window requests can continue to succeed beyond the limit. You pay for that extra usage.